Logs, error rates, and metrics from around the time of an issue can be brought into a debugging session, along with recent deploys and config changes that may correlate with it. The Engineering plugin's `/debug` skill, in Anthropic's knowledge-work-plugins repository, instructs Claude to gather these on one condition: a monitoring tool must be connected. The skill refers to that tool by the placeholder `~~monitoring`.